"What do I actually have to do to get this going?" asks the owner of a bicycle repair shop, who has no technical staff and one free afternoon.

Setting up Claude for small business, Anthropic's set of ready-to-run workflows for owners, takes three steps.

1. Connect the tools. CRM, accounting, email and payments each link in one click. He can start with one and add the rest when he is ready.
2. Turn on the workflows once. He installs the Small Business plugin, picks what Claude handles, and sets when each workflow runs: every Monday, at month-end, or when a new lead comes in.
3. Approve what matters. Claude shows its plan before it acts, and he chooses how often Claude asks for approval.

A setup guide walks him through connecting his first tools and running his first workflow.